**Clicking from a derived figure to its inputs**

A reader who sees a margin, growth rate, P/E ratio, return or year-over-year change in an earnings preview must be able to click through to each number that went into it. To make that possible, derived figures are written out in the report appendix as complete formulas, and every input is wrapped in an `<a href="#ref-N">` anchor that points to the row where the raw value is documented. A formula with bare, unlinked numbers breaks the rule. This requirement comes from earnings-preview-single, a skill in the S&P Global plugin, one of the partner-built plugins in the anthropics/financial-services repository on GitHub.